After canceling a Message Batch on the Claude API, two questions have two different places to look. Which specific requests were canceled is answered by going through the batch's individual results. How many were canceled is answered by a single number on the `MessageBatch` object, and that number is the `canceled` field inside `request_counts`. It may be zero if the batch's requests were non-interruptible.